**An update about permissions switched a tool back on**

A developer sends an update meant only to tighten a permission policy, and afterward a tool that had been disabled is enabled. The request lacked the entry that disabled it. For Claude Managed Agents on Amazon Bedrock, which is in beta, the values in an update take the place of the agent's existing ones, so anything left out isn't carried over. The field that behaves this way is `tools`, named `Tools` in C# and Go, and whatever should be kept in it must be part of the update.